Gareth, an Owner at a game studio, wiped a playtest channel's Claude setup, expecting silence there. The next morning a tester mentioned Claude and got a reply that showed no memory of earlier threads.

In Claude Tag, which runs Claude in Slack, he had used **Remove this scope**. A scope is a channel's or workspace's instructions and access. Removing it deletes the channel's sessions, memory, routines, and artifacts, but Claude stays in the channel. It keeps responding where the channel's workspace has its own setting on, or has no setting of its own and the **Slack** page's setting is on. When tagged again, it starts fresh under the access it inherits from the workspace.

To delete the data and also stop Claude, run this in the channel first, then remove the scope:

```
/remove @Claude
```